**Confirming that a Claude Code update or install worked**

To tell whether a retry installed Claude Code, such as one made after a release verification failure, read what the command prints. The text `Claude Code successfully installed!` confirms a successful `claude install`. A line whose ending is `to version <new version>`, with the new version number filled in, confirms a successful `claude update`.